"Which parts of this are not our job?" asks the lead of a veterinary-clinic scheduling product while writing an on-call runbook. Her team lets Claude reach an appointment service that stays inside the company network, and she wants to know what Anthropic covers.

The link is an MCP tunnel on Claude Platform, a research preview feature that connects a workspace to private Model Context Protocol (MCP) servers through a proxy running in your network. Its shared responsibility model gives Anthropic three duties:

- Controlling access to the tunnel.
- Validating the CA certificate you registered before it connects to your proxy.
- Making sure Claude sends requests only to tunnels that your organization owns.

Her runbook lists those three under Anthropic. Work such as guarding tunnel tokens, renewing the server certificate and configuring OAuth on each MCP server stays with her team.